Subagents count separately: with Keycloak as the authorization server for self-hosted Claude Managed Agents, a subagent gets an identity of its own, just as an agent does. This replaces the missing `agent_id` check. The operator supplies IDs and scopes for existing agents, and new agents are handled once the operator's server is set up; before then, saving an agent that names the MCP server can be refused. Each identity is a Keycloak user in no group, holding just its scopes' roles, optionally alongside Keycloak's own `default-roles-` role.